**Our proxy already takes normal Claude Messages calls, so I assumed the default provider would be enough for self-hosted Managed Agents. But it issues tokens that expire quickly. Does that matter?**

It does. On a self-hosted Claude Managed Agents server, the default `anthropic` provider fits a Claude API-format gateway that uses one long-lived credential. Three situations call for `inference.provider: gateway` with `format: anthropic-messages` instead: the gateway uses short-lived tokens, it expects its credential in another header, or it has its own model IDs. Yours is the first.

```yaml
inference:
  provider: gateway
  gateway:
    url: "https://llm-gateway.example.com/v1/messages"
    format: anthropic-messages
    model_map:
      claude-sonnet-5: "corp-claude-sonnet"
```

With this format, `url` is the complete address of the gateway's Messages route, and it contains no `{model}` placeholder. The credential is configured separately, in the `inference.credentials` block.